The owner of a genealogy website asks a developer to "make Claude faster everywhere." The site has a live research chat and a background task that indexes scanned parish records whenever it gets to them.

Latency optimization on the Claude API begins by locating the wait, because each workload shape has its own levers. A long prompt read again on every call, many calls in a loop, slow tools, long output, heavy thinking and slow outliers each point to different changes, and every lever has cases where it gains nothing or needs care. The developer therefore profiles the chat separately from the background task, since one blended number misleads, and picks levers for the largest part of the chat's wait.

The indexing task gets no latency work at all. Nobody is waiting on its result, so it belongs with cost optimization (the `cost-optimize` workflow) and Batch Processing.